**`stop_reason: "max_tokens"` in a budgeted agent loop**

`stop_reason: "max_tokens"` means a Claude Messages API response was truncated at `max_tokens`, the hard cap on tokens generated in a single request. Setting a task budget (the beta, advisory token total for a whole agentic loop, header `task-budgets-2026-03-13`) leaves this enforcement in place: `max_tokens` is still the limit that ends output. When effort is `xhigh` or `max`, give `max_tokens` a value of at least 64k so that each request has room for Claude to think and act.